To get through work with many pieces, an agent can write a program that dispatches many agents, one phase after another, and afterwards combines the results they return. The author of the program is the agent. Anthropic calls this arrangement of phased dispatch followed by a merge a dynamic workflow, which Claude Managed Agents began supporting in beta on October 9, 2026.